Lower latency and lower cost were the goals of a Claude API beta that Anthropic released on August 14, 2024. By caching a prompt and then reusing it, a developer could cut costs by as much as 90 percent and latency by as much as 80 percent, according to that release. The feature was prompt caching, and it became available without a beta header on December 17, 2024. Cache read prices vary by model, so one savings figure does not apply to all of them.